Fast mode is metered apart from standard-speed traffic on the Claude API, and the separation covers two kinds of limit. A request uses fast mode when it includes this setting:

```json
{ "speed": "fast" }
```

The first kind is rate limits: fast mode has its own, and they apply to every model with fast mode. The second kind is ramp limits, which cap how fast an organization's token usage on a model can grow. Fast mode ramp limits are separate from those for standard-speed usage of the same model. Fast mode is not available on Claude Platform on AWS.